A team moving a streaming Claude integration between clouds should check whether its target sends plain server-sent events. Amazon Bedrock's `bedrock-runtime` endpoint does not, although Messages API streaming has stable status there. The feature is likewise stable on Microsoft Foundry, Claude Platform on AWS, Amazon Bedrock, the Claude API, and both the Google managed and Anthropic managed forms of Claude Models on Google Cloud.